# Memo to the cloud automation team: one bucket to exempt

**Subject:** `acme-claude-retention` and its Cloud KMS key

Our fleet-wide scripts adjust buckets, keys and IAM grants across Google Cloud projects. Please exclude this bucket from all of them. It is customer-owned storage for Enterprise Frontier Safeguards (beta) on Claude Platform, built by the Terraform file `customer-bucket-setup-gcs.tf`. Altering what that file created can lose data or end Anthropic's access to the bucket.

**Bucket settings script.** It must not enable soft delete, a retention policy, object retention, a default hold or Requester Pays here. It must leave versioning on.

**Storage cleanup script.** No added lifecycle rule that deletes objects is allowed. The script also has to skip the folder named after our Anthropic organization ID, where nothing may be added, edited, moved or removed. Our own team's response files are the single exception, and they belong under `review-responses/` within that folder.

**Key cleanup script.** Objects become unreadable if the key or any of its versions is disabled or destroyed, or if the key's grant to Cloud Storage is taken away. The bucket's default key has to remain the one the file set.

**IAM and labeling script.** The rules, roles, grants and labels that came from the file stay exactly as created, even where they differ from our conventions.

**Anyone working in the Terraform folder.** `prevent_destroy` remains in the file. Grants are never to be the target of `terraform taint` or `terraform apply -replace=...`.

Please confirm each exclusion before the scripts next run against this project.